The QuickDesign skill's reference file `first-frame-not-camera-motion.md` (anthropics/claude-plugins-community) calls camera-motion direction unreliable within a 4-15 second segment generated with Seedance 2.0 reference-to-video (R2V). It names three outcomes. The direction gets ignored, with Seedance picking its own motion anyway. It gets randomized, so three segments come out with three visibly different motion personalities. Or it adds prompt noise that competes with the actual scene description and the quoted speech.